**Haste and restraint in Helm failures of an MCP tunnel**

A Claude Enterprise MCP tunnel on Helm can fail at install with a hook error, or later with a rollout that doesn't finish. The first calls for restraint about deletion, and the second calls for speed. (Research preview tunnels follow this guidance only on release 3.0.0 or later.)

After a hook error, wiping the namespace and starting over is the move to avoid. The `mcp-tunnel` Secret may contain a certificate authority (CA) that the tunnel already has, so both the Secret and its namespace stay. Recovery begins with the setup Job's log:

```bash
kubectl -n mcp-tunnel logs job/mcp-tunnel-setup
```

Of the four groups of tunnel messages (errors in claude.ai, setup errors, tunnel client errors and proxy errors), this log matches the setup errors. The tunnel client's log and `doctor` output match the third group, and the proxy's logs match the fourth when the `local proxy` check has failed. If the Job's pod never started, `kubectl -n mcp-tunnel describe pod <pod>` names the thing to correct. The operator then runs setup again, and those instructions state when `helm uninstall` should be used.

A stalled rollout has a deadline that a working connector can hide: the old pods serve only until they restart, so the correction should happen immediately. The diagnosis comes from the status of a new pod. `Pending` raises the question of whether the cluster has room for the pod that a rollout adds. For a status that has no specific remedy, `describe pod` again names the correction, and the operator then applies the change.